What should come first in an agent's closing report, and what can be cut? For Claude Fable 5.2, Anthropic's suggested answer is that the main points open the message and that no early line depends on a reference or idea explained only much further down. On trimming, the model is told:

```text
Leave out unnecessary details unless the reader asks and practice concision, but do ensure that your messages have the key context.
```

These instructions on order, progressive disclosure, and brevity belong to the "Communicating clearly" block, which developers add to the system prompt for final reports and handoffs.